**I'm new to Zoom Contact Center apps. When the page first loads, no events have fired yet, so how does the Zoom plugin's web example know which engagement to show?**

It asks the SDK directly. The "Engagement-Aware State" example in the Zoom plugin for Claude defines an async `hydrate()` function and calls it at startup. The function requests the engagement context and the engagement status in parallel with `Promise.all`:

```javascript
async function hydrate() {
  const [ctx, status] = await Promise.all([
    zoomSdk.callZoomApi("getEngagementContext"),
    zoomSdk.callZoomApi("getEngagementStatus"),
  ]);
  currentEngagementId = ctx?.engagementContext?.engagementId || "";
  if (currentEngagementId) ensureState(currentEngagementId);
  render(currentEngagementId, status?.engagementStatus?.state);
}
```

Once both calls resolve, it sets `currentEngagementId`. If there is an ID, it calls `ensureState`, the helper that creates a default state entry when none exists. Finally it renders with the engagement's status.